Claude Managed Agents skills, reusable file-based expertise for agents, are in beta under the header `managed-agents-2026-04-01`. Four platforms offer them, all in beta: the Claude API, Claude Platform on AWS, Claude Models on Google Cloud (Anthropic managed), and Amazon Bedrock. Amazon Bedrock delivers skills differently: agents there receive them from folders, and neither the Skills API nor a GitHub repository is involved.